# Design note: a Message Batches inventory job with the Anthropic TypeScript SDK

This job lists the Message Batches available through the Claude API, in TypeScript with `@anthropic-ai/sdk`. It has a full mode and a preview mode.

**Pagination.** Claude API list methods return results in pages. Full mode wants every batch, so it uses `for await ... of`, which makes the SDK fetch additional pages as the loop advances. Preview mode needs only the first page, so it awaits the list call and reads `page.data`. If previews later need to go further, `page.hasNextPage()` and `page.getNextPage()` allow stepping forward by hand.

```typescript
const client = new Anthropic({ logLevel: "error" });

// Full mode
for await (const messageBatch of client.messages.batches.list({ limit: 20 })) {
  console.log(messageBatch);
}

// Preview mode
let page = await client.messages.batches.list({ limit: 20 });
console.log(page.data);
```

**API version.** The job leaves the `anthropic-version` header alone. The SDK fills it in automatically with the API version tied to its own major version. A request can replace it with an option like `{ headers: { "anthropic-version": "My-Custom-Value" } }`, but doing so risks types that are incorrect and behavior that is unexpected or undefined.

**Log level.** The SDK defaults to `'warn'`, which shows warnings and errors. This job picks `'error'` to see errors alone. The more verbose choices are `'info'`, which adds info messages to warnings and errors, and `'debug'`, which adds debug messages on top; `'off'` shows no log messages.

**Debug sessions.** Switching to `'debug'` logs headers and most bodies. The SDK redacts certain authentication headers such as `x-api-key` and `authorization`, yet body content that is sensitive might remain readable, so debug output deserves a look before it is shared.